AI Fluency for Scientists (beta) on Claude Academy has learners pick a target journal, then ask Claude to find and link its AI policy and answer five questions from that policy only, not from what Claude already knows:

1. Must AI use be disclosed, and where?
2. Which uses need disclosure, and which don't?
3. Can an AI tool be an author, and who is responsible for the content?
4. What does it say about figures, images or data made with AI?
5. May AI be used when reviewing manuscripts?